**Seeing the 400 instead of a dropped block**

An edited history can have two outcomes under the Claude API's preserved-thinking check on a model like Claude Fable 5.2: the thinking after the edit is dropped, or the request fails. The Python probe's self-test, which replays a thinking block after altering the first user message, shows the drop by default. To watch that same edited replay be rejected with a 400, append `--mode error` to the command:

```text
python3 shared/preserved-thinking-migration/drop_block_probe.py --self-test --model claude-fable-5-2 --yes --mode error
```

Leaving off the last flag gives the standard self-test invocation.